**Q: When a Claude cost row belongs to a person, do I just get an ID, or can I show a name on our dashboard?**

You get more than an ID. In the example response for the Claude API's beta Get Cost By Dimension endpoint (`GET /v1/organizations/analytics/cost`), `group.actor`, the identity the usage is attributed to, is an object with five fields for a user:

```json
"actor": {
  "deleted": false,
  "email_address": "user@example.com",
  "name": "Jane Doe",
  "type": "user_actor",
  "user_id": "user_01WxYzAbCdEfGhJkMnPqRsTu"
}
```

The `type` is `"user_actor"`, and `user_id` is a tagged ID beginning with `user_`. The `name` and `email_address` fields give your dashboard readable labels. Add `group_by[]=actor` to the request to break cost out per identity.